**Q: I think the key for our Claude Code self-hosted Agent Proxy leaked. What do I do first?**

Revoke it first, in **Organization settings > Cloud environments** (https://claude.ai/admin-settings/cloud-environments). Until a new key is in place, requests through the proxy can fail and runners can exit.

Next, put a new Agent Proxy key in place. On a VM, restart the proxy after saving it, since the old key is already revoked. Run `claude self-hosted-agent-proxy doctor` and check that its `API:` line ends in `answered and took the agent proxy key`. Then confirm that this settles on `200`:

```bash
curl -s -o /dev/null -w '%{http_code}\n' http://127.0.0.1:8081/readyz
```

Afterward, rotate the saved credentials that apply to sessions in the key's environment. If more than the key may be exposed, follow the exposed-machine response instead.